**I assumed that when an API error hits a Claude Code subagent halfway through, everything it wrote is thrown away. Is that right?**

Not always. If a rate limit, overload, or server error interrupts a foreground subagent (a helper agent Claude delegated work to) that has already produced text output, Claude receives that partial text, marked as incomplete. In that case the partial output replaces the `Agent terminated early due to an API error` message.

The outcome differs when the subagent's only output so far was tool calls. Claude then gets the `Agent terminated early due to an API error` message. Claude Code v2.1.199 handled that tool-calls-only case differently and returned an empty partial result instead of the error.